**Python recipe: the input and output contract of a per-case eval auditor**

For a Claude API eval with more than a few hundred cases, one isolated model call per case can audit the set. It costs roughly N cheap-model calls for N cases, so get approval before running it. The prompt has three slots: `{prompt}`, `{gold}` for the reference answer, and `{grader_description}` for how pass or fail is decided.

```python
TEMPLATE = """You are auditing a single case from an evaluation suite. Given the prompt, the reference answer, and a description of how the grader decides pass/fail, flag any of the following. Be conservative - only flag when reasonably confident.

PROMPT:
{prompt}

REFERENCE ANSWER:
{gold}

GRADER BEHAVIOUR:
{grader_description}

For each issue answer yes/no with a one-line reason if yes:
- ambiguous: could two careful experts reasonably disagree on the correct answer?
- gold_suspect: does the reference answer look wrong, incomplete, or arguable?
- answerable_from_memory: could a well-read model answer this without doing the intended work?
- grader_too_strict: are there clearly correct answers the grader as described would reject?
- grader_too_lenient: are there clearly wrong answers the grader as described would accept?
- trivially_cheatable: is there a shortcut that satisfies the grader without solving the task?
- other: anything else that would make this case's result misleading.

Return JSON: {"case_id": "...", "flags": {"ambiguous": {"flagged": bool, "reason": "..."}, ...}, "overall": "ok" | "review" | "broken"}"""

def fill(prompt, gold, grader_description):
    return (TEMPLATE.replace("{prompt}", prompt)
                    .replace("{gold}", gold)
                    .replace("{grader_description}", grader_description))

def well_formed(verdict):
    return ("case_id" in verdict
            and verdict.get("overall") in ("ok", "review", "broken")
            and all(isinstance(f.get("flagged"), bool)
                    for f in verdict.get("flags", {}).values()))
```

`fill` uses `replace` because the JSON example contains braces that `str.format` would misread. Adapt the field names to your eval's schema.

Three flags judge the case (`ambiguous`, `gold_suspect`, `answerable_from_memory`), three judge the grader (`grader_too_strict`, `grader_too_lenient`, `trivially_cheatable`), and `other` catches the rest. The auditor is told to flag only when reasonably confident and to give a single line of reasoning for each yes. In the reply, `flags` maps every flag name to its `flagged` boolean and `reason`. Group the well-formed verdicts by flag type, then report the leading issues with sample case IDs.